**Does the model matter for Managed Agents webhooks? One of my agents is still on `claude-sonnet-4-6`.**

There is a defined list of supported models for Claude Managed Agents webhooks (beta), and `claude-sonnet-4-6` is on it. Grouped by family, the twenty model IDs are:

- Fable: `claude-fable-5-2`, `claude-fable-5-1`, `claude-fable-5`
- Mythos: `claude-mythos-5-2`, `claude-mythos-5-1`, `claude-mythos-5`, `claude-mythos-preview`
- Opus: `claude-opus-5-6`, `claude-opus-5-5`, `claude-opus-5`, `claude-opus-4-8`, `claude-opus-4-7`, `claude-opus-4-6`, `claude-opus-4-5-20251101`
- Sonnet: `claude-sonnet-5-6`, `claude-sonnet-5-5`, `claude-sonnet-5`, `claude-sonnet-4-6`
- Haiku: `claude-haiku-5-5`, `claude-haiku-4-5-20251001`

Two entries include a date suffix, `claude-opus-4-5-20251101` and `claude-haiku-4-5-20251001`, so compare the full string when you check your agents against the list.